**Q: Doesn't Claude forget everything once a conversation ends? I discussed a launch plan with it last week and would hate to start over.**

That belief is out of date. Claude has chat search and memory, which address this in two ways. Chat search lets you search your past conversations, so you can look for last week's discussion of the launch plan. Memory lets Claude remember key details across sessions, so information can carry from one conversation to a later one. Memory also counts among Claude's personalization features, the options that shape how Claude responds to you.